**Must I paste our style guide into every prompt so that Claude's merge requests in GitLab follow our conventions?**

That isn't necessary. Write the rules in a `CLAUDE.md` file at the repository root. In the Claude Code integration for GitLab CI/CD, currently in beta, this file is where you define coding standards, security requirements and project conventions. Claude reads it during runs and follows those rules when it proposes changes. Keeping `CLAUDE.md` focused and concise is recommended for performance. The `-p` prompt in each job can then stick to the task itself. You should still review Claude's merge requests as you would those of any other contributor.